Elena capped the effort level for her publishing company's editorial role, but one editor can still select a higher level and an extra model. He also belongs to a second group, and his role in their Claude Enterprise organization is set to "Custom."

Across a member's custom roles, model access is additive, and effort limits take the highest cap that any role allows. The second group's role is supplying the extra model and the higher cap, so Elena needs to adjust that role's Models tab or change his group membership.

Two exceptions limit what roles can restrict. Haiku models are always available and can't be disabled. And if the model router (beta) is turned on, it overrides model access and effort limits for Haiku 5.5, Sonnet 5.5, and Opus 5.5 in the unified Claude experience for members who have Auto.